Ruling on tool calls before any of them executes requires **Validate tool calls** to be on; Anthropic then sends a tool call frame when a model response includes them. Ruling on a file ahead of storage requires **Check files**, which yields a file frame for files that a file check covers. Ruling on a governed inference request before inference begins uses the prompt frame, sent once for that request. Anthropic holds each step until your server answers or the verdict timeout runs out. These are the three events of Inference hooks, available only in Claude Enterprise.